**Q: Writing types for Claude Security events from the Compliance API. What values can `access_via` take on the doc and repo events, and is it required?**

It is optional and nullable, with six possible values: "member", "organization_admin", "organization_capability", "organization_share", "owner" and "unspecified".

In the Claude Compliance API feed (`GET /v1/compliance/activities`), that definition applies to the four knowledge-document activities for Claude Security scan projects:

- `claude_security_knowledge_document_created`
- `claude_security_knowledge_document_updated`
- `claude_security_knowledge_document_deleted`
- `claude_security_knowledge_document_version_restored`

It also applies to the activities for adding and removing a repository, `claude_security_scan_project_asset_added` and `claude_security_scan_project_asset_removed`. Your type should accept a missing field, a null and "unspecified" alongside the other five strings.